A logistics company rolls out Claude Desktop on third-party (3P) to everyone. The next morning, Tomás at the help desk gets tickets from the accounts team asking what the coding tab in their app is for. Only the software group was supposed to have it, and nobody remembers enabling it.

Nobody had to enable it. Code, the Claude Code interface embedded in Claude Desktop on 3P, is on by default. Keeping it off particular machines takes an explicit step: the administrator turns off Code in the configuration deployed to those devices. Tomás therefore asks the administrator to change the configuration that goes to the accounts team's laptops, setting it in the place where those devices get their configuration. The software group's configuration stays as it is, and those developers keep Code without any extra setting.